To get past repeated refusals, an engineer at a water utility hard-coded `--force` into the script that ships a scheduled meter-anomaly summary. The deployment behind it had never been edited, and still `ant apply` kept rejecting it.

Some older versions of the `ant` CLI cause this themselves. `ant apply`, which syncs Claude API resources with files, read the `async_tools` field in the deployment response as an outside edit. Updating to CLI version 2.18.0 or later avoids those false refusals.

The permanent flag should come out of the script, since `--force` overwrites changes made outside the files. From 2.18.0 on, the command refuses a deployment that was paused or unpaused since its last apply, even when the server paused it after a failed run. Whenever that happens, the engineer confirms that nobody made other changes to the resources and passes the flag for that one apply:

```bash
ant apply --force
```